Running a script in a page with the Claude Messages API browser toolset takes at most two pieces of information: the code and, optionally, the tab. The JavaScript travels as a string in a field called `text`, and the tab choice goes in `tab_id`, which can be left out. Those are the only fields of the input for the `javascript_exec` action, an object named `BrowserJavaScriptExecInput`. A minimal input carries the code alone:

```json
{
  "text": "typeof window"
}
```